Risk calibration is the section of the product-legal practice profile that defines what P0 (a launch blocker) versus FYI means at a particular company. Anthropic's product-legal plugin learns it from past launch reviews and lays it out in three tables. "Usually blocks" lists the pattern, why it blocks here and the resolution path. "Usually requires work but ships" lists the pattern, work required and typical timeline. "Usually FYI" lists the pattern, why it's fine here and a caveat.